An auction house's PHP worker watches an agent write lot descriptions, and it exits only when the session shuts down completely. The catalogue is finished, the agent has gone quiet, and the worker still holds its queue slot.

Claude Managed Agents reports session state on the event stream through status events, and the loop has to check two of them. `session.status_terminated` always ends the loop. `session.status_idle` ends it too, with one exception: when the stop reason type is `requires_action`, the session is waiting on the client, and the loop keeps streaming.

```php
// $stream comes from $client->beta->sessions->events->streamStream()
foreach ($stream as $event) {
    if ($event->type === 'session.status_idle' && $event->stopReason->type !== 'requires_action') {
        break;
    }
    if ($event->type === 'session.status_terminated') {
        break;
    }
}
$stream->close();
```

With both checks in place, the worker leaves once the descriptions are done and stays connected while a tool call awaits approval.